Priya is adding a "redo my last question" button to a chat product. The button rewinds one turn, and she worries that it could silently throw away more than that turn.

In the Python Agent SDK, `resume_session_at` loads a resumed conversation only up to a given message UUID. The companion `ClaudeAgentOptions` option `resume_drops_turn` guards that cut. It takes the UUID of the user prompt whose turn the truncation discards. When it is set, the CLI refuses the resume if the discarded range holds entries not attributable to that turn.

```python
options = ClaudeAgentOptions(
    resume=session_id,
    resume_session_at=message_before_prompt_uuid,
    resume_drops_turn=last_prompt_uuid,
    fork_session=True,
)
```

The three variables are strings from her app. The option requires Python Agent SDK 0.2.137 or later and Claude Code v2.1.223 or later. The CLI bundled with those SDK versions satisfies the Claude Code requirement.